**The example export paths `~/claude-export` and `$env:USERPROFILE\claude-export`**

`~/claude-export` on macOS and `$env:USERPROFILE\claude-export` on Windows are the example destinations for a Claude Office add-in export in Anthropic's `claude-for-msft-365-install` plugin. Both are inside the user's profile on the same device that holds the original data. Before a rebuild, reimage or profile cleanup, the export has to be moved off the device to storage that only the people who need it can read. Otherwise it is wiped along with the original.